An account executive forwards a two-way confidentiality agreement from a partner and assumes that, since both companies protect each other's information, it makes no difference who is buying and who is selling.

The nda-review skill in Anthropic's `commercial-legal` plugin treats it as a question to settle first. Before applying the team's playbook, Claude is told to determine which side the company is on. If the counterparty is a vendor or partner evaluating the company's product, the company is sales-side. If the company is evaluating theirs, it is purchasing-side.

Mutual non-disclosure agreements still have a side under the skill, decided by whose paper it is and which direction the evaluation is running. Here the partner is evaluating the executive's product, which points to sales-side. The skill says the side is usually obvious from context, and when it is not, Claude asks.